Amara, a junior consultant, has a habit from earlier jobs: she drafts slides in a plain file and pastes them into the client's branded design at the end. Now that she has Claude inside PowerPoint, she asks whether to keep that order.

With Claude for PowerPoint she should reverse it. The recommended practice is to have the template already applied to the deck before asking Claude to generate content. Claude reads the slide master, layouts, fonts, and color scheme of the deck and uses them as it creates or edits slides, so the template needs to be there first. Amara loads the client template, then types a request such as "Add an executive summary slide using the one-column content layout." Afterward she still checks that the output matches the brand guidelines.